**Giving a whole team the same MCP tools**

When every developer on a repository should have identical Model Context Protocol (MCP) tools and services in Claude Code, the server definitions need to travel with the code. Claude Code supports this through a `.mcp.json` file at the project root, which you commit to version control. Servers defined there load in that project and not in others. The scope that stores servers this way is project scope.